**Approved use cases first: the framing effect**

Approved use cases are the applications of AI tools that a nonprofit's AI usage policy allows, such as donor communications, grant research and administrative tasks. Placing them ahead of the restrictions changes how the policy comes across: it is framed as enabling responsible use rather than just limiting behavior. Claude Academy gives this reason in its "Generate an AI policy" use case, where the policy is drafted with Claude and then presented to staff. The restrictions are still covered, only later in the order.